Priya consults for two clients that both use Claude Desktop on 3P with Outlook and Teams. She wrote a checklist for the first client on deciding who may have Claude send mail or edit files, and she hopes to reuse it for the second, which runs a GovCloud deployment.

The checklist should not be carried over. The write-action controls for the remote Microsoft 365 connector, such as approving or revoking write scopes (permissions like `Mail.Send`) on the **M365 MCP Server for Claude** app in Microsoft Entra, apply to the connector service at `microsoft365.mcp.claude.com`. FedRAMP and GovCloud deployments use a different connector app ID and a different connector service hostname. For write actions on either kind of deployment, the administrator contacts their Anthropic representative. Priya keeps her checklist for the client on the standard host and sends the second client's question to Anthropic.